**Q: My Claude Code command wipes a cache and I'm nervous about someone running it by accident. Is there a standard way to make it check first?**

There is a pattern for it. The command-development skill (plugin-dev plugin, anthropics/claude-plugins-official) calls it "Simple Yes/No Decision", Pattern 1 in its interactive-commands reference. The command guards the destructive operation with AskUserQuestion, the tool for asking the user to choose, and the question states what will be deleted:

```markdown
Question: "This will delete all cached data. Are you sure?"
Header: "Confirm"
Options:
  - Yes (Proceed with deletion)
  - No (Cancel operation)
```

The command then spells out both branches. If the user selects "Yes", it executes the deletion and reports completion. If the user selects "No", it cancels the operation and exits without changes.